**What happens when an agent hook fires**

An agent hook (`type: "agent"`, experimental) in Claude Code runs as a short sequence. First, Claude Code spawns a subagent and gives it the hook's prompt along with the hook's JSON input, which describes the event. The subagent then investigates with tools like Read, Grep, and Glob. After up to 50 turns, it returns a structured decision in this form:

```
{ "ok": true/false }
```